**How to write the buyer's side of a quote request**

Some of what makes bids comparable is information the buyer supplies. These steps follow the bid-comparability reference in the supplier-quote-request skill of the Claude for Manufacturing plugin.

**1. Assemble the demand picture.** Draw quantities from three places. Take historical usage from the ERP (the plant's enterprise resource planning system) and state the window it covers. Add the open demand currently on the books. Include forecast or estimated annual usage, and label it clearly as a forecast. The reference points out that suppliers price 100 a year very differently from 10,000 a year. A quantity sent without volume context gets priced defensively, and the plant pays for that pessimism on every part.

**2. Fix the commercial basis.** Write down the terms that all bids must assume: Incoterms (standard trade terms for delivery) or another freight basis, packaging, and payment terms. When suppliers are left to choose their own, one may quote a delivered price while another quotes ex-works, a gap that stays hidden until the invoice arrives.

**3. Set the response schedule.** It has three parts:

- a due date for the response;
- who receives it, and how it should be sent;
- a named contact for technical questions.

**4. Attach the shared-answers note.** Beside the technical contact, state that an answer given to one bidder will be shared with all of them. The reference gives two reasons for the note: it is fair, and it prevents a drift in scope that nobody sees.